After Ravi approves a command from his tablet, Claude also receives "yes abcde" as though it were a chat message. He's a bioinformatics researcher, and his TypeScript bridge is missing one line.

In a Claude Code channel (an MCP server pushing events into a session) with permission relay, a matched reply becomes a verdict notification, and the handler then returns so the text isn't forwarded as chat:

```ts
const m = /^\s*(y|yes|n|no)\s+([a-km-z]{5})\s*$/i.exec(message.text)
if (m) {
  await mcp.notification({
    method: 'notifications/claude/channel/permission',
    params: {
      request_id: m[2].toLowerCase(),
      behavior: m[1].toLowerCase().startsWith('y') ? 'allow' : 'deny',
    },
  })
  return
}
```

`mcp` is the channel's `Server`, `m[1]` is the verdict word and `m[2]` is the request ID. `allow` lets the tool call proceed, `deny` rejects it, and neither affects future calls. The sender check must come before this block. Channels are in research preview, and Team and Enterprise organizations must enable them.